**The `status` field of Validate External Key**

`status` is the response field of the Claude API's Validate External Key endpoint (`POST /v1/organizations/external_keys/{external_key_id}/validate`) that reports the outcome of the check. It has two possible values. `"success"` means that the encrypt/decrypt roundtrip against the customer's configured KMS (key management service) key succeeded. `"failure"` means that the roundtrip either failed or timed out, and the `error` field then carries the details.